**Q: I exported a Claude Sheet through the Compliance API and the charts are gone, yet there's an extra hidden tab I never made. Is the file corrupt?**

Both things are expected. A Claude Sheet is an Artifact whose `artifact_type` is `claude_sheets`. Downloading it from `GET /v1/compliance/apps/code/artifacts/{artifact_id}/content` (Download Code Artifact Content) requires `multi_file_format=zip`, and the result is a ZIP archive with one file, `01-<id>.xlsx`, where `<id>` is an opaque identifier. That ZIP has no `files.json` index.

The .xlsx file contains all of the Sheet's tabs. When the Sheet has dropdowns, the export adds one more hidden tab that lists their options, which explains the tab you found. Charts, conditional formatting and comments are left out, among other things, so the file carries the Sheet's data without being a full copy of the Sheet.